# Code review: adding header mirroring to an MCP tool

**Change under review.** A Model Context Protocol (MCP) server on the Streamable HTTP transport needs its load balancer to route tool calls by region. The first draft kept a list of mirrored parameters in a metadata field outside the tool schema, generated header names from parameter names, and mirrored every argument. The comments follow SEP-2243 (created 2026-02-04, status Final), which records the design as accepted; the current specification takes precedence.

**Comment 1: move the mapping.** The `x-mcp-header` annotation, which marks a parameter for mirroring into an `Mcp-Param-{Name}` header, belongs directly in that property's JSON Schema. A reader then sees which parameter is mirrored without consulting a second structure.

**Comment 2: write the name out.** Deriving it is fragile. Property names are case-sensitive but header names are not, and parameter names can hold any Unicode while header names are restricted to ASCII. An explicit name also avoids inventing a scheme for nested properties.

**Comment 3: mirror less.** Tool authors SHOULD reserve the annotation for parameters with clear infrastructure benefits. Here the load balancer reads `region`, and no intermediary uses `query`.

Revised schema:

```json
{
  "inputSchema": {
    "type": "object",
    "properties": {
      "region": { "type": "string", "x-mcp-header": "Region" },
      "query": { "type": "string" }
    }
  }
}
```

**Comment 4: keep the scope narrow.** The mechanism covers `tools/call` requests only, because no other MCP primitive has an `inputSchema` able to carry JSON Schema extension keywords. The shared helper should therefore not be applied to other request types.